A site engineer returns from a day on a construction project to find a long chain of replies about a change to a foundation drawing, ending with a question addressed to him. He wants help composing an answer that reflects what was already said. With Claude in Slack, the Claude app Anthropic released for Slack workspaces on October 1, 2025, he can use what Anthropic calls thread participation. He adds Claude to the thread by mentioning @Claude, which works in any thread. Claude then drafts a response based on the conversation context, meaning the discussion in that thread. The engineer reviews the draft before sharing it, so he decides what his colleagues see.